Chloe consults for clients with different GitHub setups. She exported `GITHUB_TOKEN`, and Claude Code shows pull request status in the footer for her github.com repositories but not for a client's own GitHub host.

Claude Code's PR status needs a GitHub token, and it finds one based on the host of the repository's remote:

- **github.com**: `GH_TOKEN`, `GITHUB_TOKEN`, or the token saved by `gh auth login`.
- **A GitHub Enterprise host set as `GH_HOST`**: `GH_ENTERPRISE_TOKEN`, `GITHUB_ENTERPRISE_TOKEN`, or the token saved by `gh auth login --hostname <host>`.
- **Any other GitHub host**: only the token saved by `gh auth login --hostname <host>`.

Her `GITHUB_TOKEN` applies to github.com alone. For the client's host, this command fits whether or not she has set `GH_HOST`:

```bash
gh auth login --hostname <host>
```